**Q: Am I right that we can start with the intent.md play in Anthropic's AI-native SDLC playbook without adopting any other play first?**

A: Yes. The playbook lists its prerequisites as "None." This play, in which an idea is written up with Claude as a markdown proto-spec named intent.md, does need three pieces of infrastructure. People who are not engineers need access to Claude, through claude.ai or Cowork. The organization needs an agreed template for intent.md. And the files need a shared, version-controlled home that the product owner watches.